Sana demos a command-line helper to her team, and there is an awkward pause after she types her question. She had thought about sending a throwaway prompt at launch just to get things moving.

The TypeScript Agent SDK handles this without a dummy prompt. She calls `startup()` early, for example on application boot, and it spawns and initializes the Claude Code subprocess. When the real prompt is ready, she calls `.query()` on the handle it returned.

```typescript
import { startup } from "@anthropic-ai/claude-agent-sdk";

const warm = await startup({ options: { maxTurns: 3 } });

for await (const message of warm.query("What files are here?")) {
  console.log(message);
}
```

The options, here `maxTurns: 3`, go to `startup()`, and the prompt goes to `warm.query()`. Subprocess spawn and initialization now happen outside the critical path, before Sana's question is typed.